A TypeScript developer following the next major version of the MCP SDK assumes the new inspector will launch on top of it. He is about to tell his team to expect both together.

The plan separates them. According to the charter of the Model Context Protocol's Inspector V2 Working Group, Inspector Core, the code shared by the Web, CLI and TUI Inspectors, should be running on MCP TypeScript SDK V2 by the end of Q3. That is one quarter after the end-of-Q2 target for general availability of the new Inspector family. The milestone also carries a condition: it is gated by the TypeScript SDK Working Group's delivery schedule, and the work item is listed as blocked for that reason. SDK maintenance is outside the Inspector group's scope. He tells his team that the Q3 date depends on the SDK group delivering V2.